`build-connector` is what the report-builder skill in Anthropic's Small Business plugin tells Claude to offer when the owner wants a report to use a tool that isn't connected or listed. It checks the connector directory first and connects through Zapier otherwise, and it never hand-builds against a raw API. Once the connection exists, the tool joins report-builder like any other optional connector, under the same approval gates.